**Q: My colleague insists that anyone using Claude through a cloud provider must sign new Anthropic terms before running Claude Opus 5.6 with zero data retention. True?**

Not in every case. For an organization that uses Claude through a cloud provider, the starting point is confirmation from its Anthropic account team that it's eligible to use Claude Opus 5.6 with zero data retention. Once it has that, no additional terms with Anthropic are needed for its own internal use or for non-promptable offerings.

Your colleague is right about promptable offerings. For those, you must accept the Platform Zero Data Retention terms first, unless terms you already signed cover Claude Opus 5.6. Without confirmed eligibility, use the model with 30-day retention.